A support team releases a reworded system prompt for its Claude Managed Agents agent at noon. Sessions that began that morning carry on unbroken on the configuration they started with. By afternoon the new prompt proves worse, so the team has new sessions reference the previous configuration, using `{type: "agent", id, version: N}` with the earlier number, while it investigates. Both the undisturbed sessions and the quick step back are possible because of agent versioning, which records each change as a new immutable version.